**Question:** I've always believed any bad model behavior yields to the right wording. We moved our app to a newer Claude model to save money, and one kind of failure survives every rewrite. What am I missing?

**Answer:** Possibly nothing in the wording. Some model failure modes cannot be fixed by editing the prompt. During measured cost-reduction work, one newer model's failure mode turned out not to be prompt-addressable at all. That finding concerns a single model in that work, so it doesn't diagnose your case, and your own eval has to do that. It does correct the assumption, though: prompt tuning on a chosen model is one step in a cost search, and it carries no guarantee of repairing every failure that the model shows.